The redline format in the `/review-contract` skill, part of the Legal plugin in Anthropic's knowledge-work-plugins repository, has six fields for each proposed contract edit: Clause, Current language, Proposed redline, Rationale, Priority and Fallback. The rationale runs 1-2 sentences and must suit external sharing, and the priority takes one of three values.

```
**Clause**: [Section reference and clause name]
**Current language**: "[exact quote from the contract]"
**Proposed redline**: "[specific alternative language with additions in bold and deletions struck through conceptually]"
**Rationale**: [1-2 sentences explaining why, suitable for external sharing]
**Priority**: [Must-have / Should-have / Nice-to-have]
**Fallback**: [Alternative position if primary redline is rejected]
```